One token verifier for everything from Anthropic was the plan at a company that makes an internal-wiki product. It accepts tokens from Claude Managed Agents without trouble, yet every token from Claude Tag is rejected.

That result is expected. The verifier implements the checks for workload authorization grants, the signed JWTs that identify a Managed Agents agent and its organization to an OAuth authorization server (in beta, by request). Their format is based on the Workload Authorization Grant draft specification at https://datatracker.ietf.org/doc/draft-carleton-workload-authz-grant/. Those checks apply to Claude Managed Agents only. Claude Tag's tokens have a different format and do not pass them.

To accept Claude Tag as well, the wiki team follows the separate guide "Connect an authorization server" at https://claude.com/docs/claude-tag/admins/federated-access/authorization-server.